**Ruby throws a `NameError` on `Anthropic::AwsClient.new` when I try Claude Platform on AWS. Is my gem broken?**

The spelling is enough to cause that error. The Ruby class for Claude Platform on AWS writes `AWS` in capitals, `Anthropic::AWSClient`, and `AwsClient` raises a `NameError`. Make sure both gems are installed:

```bash
gem install anthropic aws-sdk-core
```

You can pass the AWS region and your Claude workspace ID as arguments:

```ruby
client = Anthropic::AWSClient.new(aws_region: "...", workspace_id: "...")
```

The alternative is to set `AWS_REGION` and `ANTHROPIC_AWS_WORKSPACE_ID` in the environment and give no arguments:

```ruby
client = Anthropic::AWSClient.new
```

Both values must come from one of those two places, because neither has a default.